Personal Finance in Claude can draw on a person's linked accounts, and that affects what a shared chat reveals. If Claude used those linked accounts in a chat, the shared snapshot shows the person's messages and Claude's responses, including any figures from the accounts. The snapshot, which is the view that opens from the shared link, can also show a chart or artifact that Claude made, figures included.